An administrator at a ferry company clicks **Test connection**, and the screening server refuses the request. Its developer had written an allowlist of three product names and rejected everything else.

The server handles Inference hooks, the Claude Enterprise feature that sends governed requests to an organization's AI security server for an allow or deny verdict. The allowlist held the common values of `source.application`: `claude-ai`, `claude-code`, and `cowork`. Connection tests carry a different value, `config-test`, and so do automatic circuit-breaker recovery checks.

Adding a fourth name would only patch the symptom. `source.application` is an open string and not a closed enum, new values may appear, and the server must not reject a request because it doesn't recognize one. The developer removes the rejection:

```python
KNOWN = {"claude-ai", "claude-code", "cowork", "config-test"}
app = frame["source"].get("application")
label = app if app in KNOWN else "other"
```